**`sk-ant-api01-...` versus `sk-ant-admin01-...` on the Compliance API**

Compliance Access Keys (`sk-ant-api01-...`) are the sole key type that the organization directory and settings endpoints of the Claude Compliance API accept. They are created in claude.ai, or at admin.claude.com if the parent organization is enrolled in Centralized Management. Admin API keys (`sk-ant-admin01-...`) are a different type, and calls to these endpoints authenticated with one return 403 Forbidden.